Two editors at a trade newsletter read the same Claude-written digest of a report. One calls it sharp, and the other says it dropped the interesting parts. Their engineer concludes that quality cannot be measured here and proposes shipping without tests.

The Claude Cookbook guide "Summarization with Claude" (August 2024) agrees with half of that reasoning. It treats summary quality as very subjective: readers value different things, and the best summary depends on use case, audience and desired detail. It still holds that feasible ways exist to evaluate summaries and feel comfortable with the results. The engineer can combine automated metrics such as ROUGE scores, regular-expression checks and task-specific criteria, for example through custom evaluations in Promptfoo, the evaluation tool the guide uses. ROUGE should not stand alone, because it has limits in capturing coherence, factual accuracy and relevance.